Calling `https://auth.claude.com/v1/oauth/token` does not make that URL the right audience for the JWT that authenticates a Claude Platform OAuth (beta) app. The client ID is also wrong, and so is a list of several audiences. The client assertion needs a single audience, the one configured for the app, for example `https://auth.claude.com`. To find it, open the app's **Client authentication** tab and read **Expected audience**; the identity provider puts that value into the `aud` claim.